Yusuf manages a game studio's engineering budget and wants to break Claude Code traffic down by how it was produced: fast mode or not, main conversation or background work, light or heavy effort.

Three attributes on Claude Code's OpenTelemetry `claude_code.api_request` event give him those cuts. `speed` is `"fast"` or `"normal"` and shows whether fast mode was active. `query_source` names the subsystem that issued the request, with values such as `"repl_main_thread"`, `"compact"`, or `"agent:custom"` for a user-defined subagent. `effort` is the effort level applied: `"low"`, `"medium"`, `"high"`, `"xhigh"` or `"max"`.

His grouping needs a bucket for missing values, because `effort` is absent whenever Claude Code sends no effort level, for example on a model that doesn't support effort.